Three teams at a logistics firm share one Claude integration, each tuning how hard the model thinks. Their lead, Hana, keeps a spreadsheet of who uses which settings, and it is always out of date.

OpenTelemetry tracing shows what was really sent. The Claude API and the Anthropic SDK emit an `anthropic.messages.create` span for a Messages request, and it records three settings:

| Attribute | Request value |
| --- | --- |
| `gen_ai.request.reasoning.level` | `effort` in `output_config` |
| `anthropic.thinking.type` | `thinking.type` |
| `anthropic.thinking.budget_tokens` | `budget_tokens` in the `thinking` object |

The first two are strings and the third is an integer. Each attribute is absent when the request doesn't set the value, so the span doesn't fill in a default. Hana groups spans by these attributes, and she treats a blank as a request that left the setting out.